**Q: What's `zTscoder.exe`, and what does it have to do with recording Zoom meetings from a Windows app?**

It's an encoder, and monitoring it is one of the topics in the Local Recording guide of the zoom-meeting-sdk-windows skill. That skill is part of the partner-built Zoom plugin in Anthropic's knowledge-work-plugins repository, and the guide, at `examples/local-recording.md`, is the one it lists for recording meetings with the Zoom Windows Meeting SDK.

The guide covers local MP4 recording. Besides monitoring the `zTscoder.exe` encoder, it walks through the permission request workflow and addresses gallery view versus active speaker.